A modern MCP server can still receive `notifications/cancelled` from the MCP Inspector, depending on how it is connected. Two conditions must both hold before the Inspector switches to closing a request's SSE response stream: the connection must be modern (the 2026-07-28 revision of the Model Context Protocol) and the transport must be Streamable HTTP. The case where a modern connection continues to use the notification is stdio, which cancels tool calls the same way in either era.